"Can I make just the upload rules log-only for a few days?" asks a developer at a ski resort operator, whose server already blocks some employee prompts to Claude.

Not through the settings. Inference hooks for Claude Enterprise offers **Shadow mode**, an option under **Mode** in which the AI security server receives traffic and returns verdicts while a deny blocks nothing. It has no files-only version. Selecting it to try rules for file checks (beta) also stops prompts and tool calls from being blocked for as long as it's on. If the resort accepts that, the developer first writes down the current **Mode**, either **Allow the request** or **Block the request**, then selects **Shadow mode** and turns on **Check files**. When the server's records look right, she sets **Mode** back to the value she noted.